`/mobile` is a Claude Code command that displays a QR code pointing to claude.ai/mobile. That address opens the right app store for your phone, where you can install the Claude app for iOS or Android. Run it inside a Claude Code session:

```text
/mobile
```

Two other commands, `/ios` and `/android`, do the same thing as `/mobile`.